Priya, a technical writer at a tooling company, is preparing an internal note on how changes to the Model Context Protocol (MCP) get proposed. She finds a document on the subject and wonders whether she can quote it as today's rulebook.

The document is SEP-1850, "PR-Based SEP Workflow", a Process-type SEP (a SEP is an MCP proposal). It was created on 2025-11-20 and accepted on 2025-11-28 by a vote in Discord of 8 Yes, 0 No and 0 Absent. Its status is Final, and it is preserved as a historical record of the design as accepted, so protocol changes made after finalization do not appear in it. Priya can cite it for what was decided in November 2025. For authoritative requirements she needs the current MCP specification and its changelog.